Best Friends said it took part in Anthropic's design partner circle, which let it help shape tools around real nonprofit challenges, and its representative was impressed by how quickly feedback became practical improvements. A global nonprofit also quoted on the Claude for Nonprofits page tested every skill and told Anthropic that the first version assumed a small US charity. It said the next version handled a job posting for a role in Bogotá with Colombia's context in mind.